**Making funder correspondence sound like the organization**

A cover letter or a message to a funder should read as though the organization wrote it, not a proposal shop. To get that result, Claude is told to consult the shared voice profile whenever it writes a cover letter, submits questions about a solicitation, or corresponds with a program officer in any way. This instruction comes from the drafting reference of grant-rfp-writer, a skill in the Small Business plugin by Anthropic.